Claude Managed Agents, enabled with the beta header `managed-agents-2026-04-01`, is in beta on three platforms: the Claude API, Claude Platform on AWS, and Claude Models on Google Cloud (Anthropic managed). Its sessions, with or without a mounted GitHub repository, are stateful resources, and their transcripts persist until you delete them. The feature is not eligible for zero data retention (ZDR), with one exception: self-hosted Managed Agents under Legacy ZDR.